**Does Anthropic's Small Business plugin treat a connected Google Drive as mine automatically?**

No. The plugin, published in the GitHub repository anthropics/knowledge-work-plugins, works from the opposite principle: a connected document store is not the business owner's by default. That principle is written down in the shared file `small-business/shared/tenant-scope.md`, which applies across the plugin. The file sets four rules. A document store is an input for the owner's own files only, and ownership is confirmed before the first read. Queries search by name and never browse. A missing data connector never falls back to a document store. Anything taken from a mismatched store is discarded, not summarised.